Overwriting an old tool result with a newer one looks tidy, but on the Claude API it's the wrong move for an async tool call that was still running during compaction at a token threshold. Send the newer result in a new block. The call and its latest result stay unchanged in `messages` (`Messages` in C# and Go). Editing or deleting that call is one cause, not the only one, of an error containing `The block is bound to a different conversation`.